**`type` (Claude beta browser toolset)**

`type` is an action in the browser toolset of the Claude beta Messages API that types a literal string at the current focus. Its input, `BetaBrowserTypeInput`, holds a `text` string with the text to type and an optional `tab_id`. When `tab_id` is omitted, the action runs on the active tab.

```json
{
  "type": "tool_use",
  "id": "call_1",
  "name": "type",
  "toolset_name": "browser",
  "input": { "text": "running shoes" }
}
```